**Keeping Foundry settings out of Ruby source code**

*Can the Microsoft Foundry client be configured from the environment, or must I hardcode arguments?*

Either route works. `Anthropic::FoundryClient`, the Anthropic Ruby SDK's client for Claude on Microsoft Foundry, is part of the main `anthropic` gem. To configure it from the environment, set `ANTHROPIC_FOUNDRY_RESOURCE` and `ANTHROPIC_FOUNDRY_API_KEY`. To configure it in code, give the constructor `resource:` and `api_key:`:

```ruby
client = Anthropic::FoundryClient.new(
  resource: "your-resource",
  api_key: "your-api-key"
)
```

If you authenticate with Microsoft Entra ID, supply `azure_ad_token_provider:` to the constructor where `api_key:` would otherwise go.